**Streaming in a tool-using agent on the Messages API**

Streaming lets the users of a tool-using agent see which tool Claude chose while they are still waiting. In an agent built on Anthropic's Messages API, a streamed response arrives as it is produced instead of all at once at the end, so the application can show what is happening. Streaming handles visibility during the wait. Its companion fix, running independent tool calls in parallel, makes the wait itself shorter.